**Cache usage still uneven after careful ordering**

A developer runs every sample request at `medium`, then every request at `high` in the same order, and finds that the two runs recorded very different prompt cache usage. Total cost is now an unreliable basis for judging the two Claude API effort settings. Two actions follow: say in the findings that the cache meters differed, and weight the reading of the effort sweep toward output-side cost.